**I have a PDF that three people need to sign, and the director has to go last. Can the RIA Sign plugin in Claude handle that, and can it confirm who's actually signing?**

Yes on both counts. RIA Sign, the WhatsApp e-signature plugin in the Claude marketplace, can send a PDF for signature to one or more signers and supports a signing order, so you can place the director last. It also offers identity checks in the form of a selfie and an ID photo. Those checks are optional, so you decide whether to use them. Keep in mind that sending the document dispatches real WhatsApp messages to the signers.